gtm-publish-review is the skill in the Claude marketplace plugin Google Tag Manager Skills by PaidSync.ai that reviews a Google Tag Manager change before it goes live and plans the way back, meaning a rollback. The review covers what a workspace or version adds, removes or changes against the live version, the risk of each item, and a preview test.